To save space, the author of a telescope-observing planner intends to tidy the last two exchanges before resending them: drop Claude's thinking blocks, trim the wording, and append the summary of the earlier night's planning at the end.

Keep-tail compaction on the Claude API (beta, header `compact-2026-09-04`) calls for something different on both counts. The feature summarizes older turns into a compaction block while recent turns stay verbatim, and the request that follows lists its messages in this sequence:

1. The compaction block that the API returned.
2. The kept turns.
3. The stargazer's new `user` message.

Kept turns go back exactly as they appear in the history, and that includes their thinking blocks. In Python with `claude-opus-5-6`, where `summary` is the compaction response and `recent` holds the untouched turns:

```python
history = [{"role": "assistant", "content": summary.content}, *recent]
history.append({"role": "user", "content": question})
```